**Printing Claude API call spans to the console in Java**

To see the OpenTelemetry spans of your Anthropic Java SDK calls as console output, work through four stages: build a tracer provider, make it global, create the client and send requests, then close the provider. The console output comes from the first stage, where a `SimpleSpanProcessor` feeds a `LoggingSpanExporter`.

```java
// 1. Build
var tracerProvider = SdkTracerProvider.builder()
    .addSpanProcessor(SimpleSpanProcessor.create(LoggingSpanExporter.create()))
    .build();
// 2. Register globally
OpenTelemetrySdk.builder()
    .setTracerProvider(tracerProvider)
    .setPropagators(ContextPropagators.create(W3CTraceContextPropagator.getInstance()))
    .buildAndRegisterGlobal();
// 3. Create the client
var client = AnthropicOkHttpClient.fromEnv();
// ... make calls ...
// 4. Close
tracerProvider.close();
```